`CLAUDE_CODE_MCP_SERVER_NAME` and `CLAUDE_CODE_MCP_SERVER_URL` are environment variables that Claude Code 2.1.85 added to MCP (Model Context Protocol) `headersHelper` scripts. With them, a single helper script can serve multiple MCP servers. The same version changed MCP OAuth to follow RFC 9728 Protected Resource Metadata discovery when finding the authorization server.

```
CLAUDE_CODE_MCP_SERVER_NAME
CLAUDE_CODE_MCP_SERVER_URL
```